An operations analyst at a freight broker has pulled data from a handful of shipping documents by hand. Thousands more are coming, and he wants a setup he can try on real samples first and then reuse across the whole volume.

According to its Claude marketplace listing, the Extend plugin supports that sequence. Users can build and test reusable extractors, classifiers and workflows on real documents, then run them at scale in their Extend workspace. An extractor pulls fields, tables or line items out of documents, and a classifier identifies document types. Because they are reusable, the analyst can build them once, check them against actual shipping documents, and then run them over the large batch in his Extend workspace.